**Q: Resistant hypertension is documented. If I1A.0 goes on the claim, I still keep I10, yes?**

Yes. Anthropic's icd10-cm-skill, which ships in the Claude for Healthcare plugin, treats I1A.0 as an add-on code and says that add-on codes accompany their base code and never replace it. Resistant hypertension is the example it gives: I1A.0 is assigned in addition to I10.

The skill states the rule generally for ICD-10-CM coding from clinical notes. Whenever an add-on code is used, the base code stays on the claim. A draft that lists I1A.0 and drops I10 breaks that rule.